**How to set up a Claude chat for extending a spreadsheet you inherited**

These steps prepare Claude to explain an existing spreadsheet model and return an extended version of it.

1. **Enable file creation.** Open Claude's settings and confirm that file creation is on. This is required for Claude to produce an extended spreadsheet with working formulas.

2. **Upload the file.** Click the (+) button in the chat bar and browse to the spreadsheet, or drag it into the chat box area. An XLSX revenue model is a typical upload, and any additional data files you want analyzed go in the same way. With the file uploaded, Claude can read formulas and trace cell references directly.

3. **Decide on Extended Thinking.** This setting is optional. Turning it on lets Claude develop sophisticated layouts and logic during multi-step tasks.

4. **Write the request.** The sample prompt in the Claude Academy use case "Understand and extend an inherited spreadsheet" is a good pattern. It concerns a SaaS revenue model left by a colleague named Marcus, and it moves in this order:
   - It directs Claude to what is already documented: a Legend tab and a few cell comments.
   - It asks how the four tabs connect, what the seasonality adjustment and CAC Payback (customer acquisition cost payback) formulas actually do, and whether anything important is undocumented.
   - It requests visual elements, suggesting data bars on the margins or a column of growth from baseline, plus comments on complex formulas.
   - It closes with the extension: "Then extend the model through Q3 2026, following Marcus's patterns."